The use-case-triage skill in Anthropic's ai-governance-legal plugin (claude-for-legal repository) follows a fixed workflow. Claude clarifies the proposed AI use case if it is vague, then runs a registry lookup, a red line check and a classification, in that order. The output contains the classification, the reasoning, a conditions table if the result is conditional, the governance tier and any cross-plugin handoffs. When the use case was not already in the team's registry, the skill has Claude propose a registry update.